**If a supplier only prices some of the quantities we asked for, I assume Claude for Manufacturing just drops the unpriced ones from that bid. Is that how it works?**

No, the unpriced quantities stay. A quantity break is one of the order quantities that the quote package asked suppliers to price. When Claude ingests a bid under step 11 of the plugin's `supplier-quote-request` skill, a break that the package requested and the supplier did not price remains on the bid record with null values. The skill's reason is that this is "the gap a buyer most needs to see". If a package asked for three breaks and a supplier priced two, the record still shows all three, with nulls against the third.